**Q: How many parallel requests should my eval runner send to the Claude API? We share quota with other teams.**

Max out concurrency up to the rate limit, on one condition: retries must back off with jitter (randomized wait times). In a hill-climbing loop, where you change a Claude-powered app and rerun a fixed eval each round, the cadence is gated on how fast each pass finishes, so high concurrency is worth having.

Your shared quota makes the condition important. A hot retry loop, one that retries without backing off, combined with maxed-out concurrency converts someone else's burst of traffic into your zero scores. Get backoff with jitter in place first, then raise concurrency.